An agent supporting a point-of-sale product asks about an old receipt printer. The search turns up only a dated guide and a ticket that says the opposite. On a second question, it turns up nothing at all.

Anthropic's `/customer-research` skill, in the customer-support plugin, has a confidence label for each case. Low Confidence applies when the answer is inferred from related information, the sources are outdated or potentially unreliable, or they contradict each other. The suggested wording is: "I wasn't able to find a definitive answer. Based on [context], my best assessment is [answer], but this should be verified before sharing with the customer."

Unable to Determine applies when no source has relevant information, or the question requires specialized knowledge the sources lack. Claude is then to point elsewhere: "I couldn't find information about this. I recommend reaching out to [suggested expert/team] for a definitive answer."